**Identifying the prompt of a scheduled task**

When a user-configured scheduled task fires, its prompt is delivered to a session, and an application using the Claude Agent SDK for TypeScript may want to pick out that delivery. Release 0.3.214 made this possible through the message's origin. Within `SDKMessageOrigin`, the `task-notification` member gained an optional field, and such deliveries are marked with `subkind: 'scheduled-trigger'`.